The `inference.gateway.*` and `inference.credentials.*` keys configure a model gateway, which is a service that receives model calls from a self-hosted Claude Managed Agents server. The server applies both groups only when `inference.provider` is `gateway`. Four of the keys are required and have no default: `inference.gateway.url`, `inference.gateway.format`, `inference.gateway.model_map`, and `inference.credentials.supplier`. The `env` supplier used below also needs the name of the variable that holds the key.

```yaml
inference:
  provider: gateway
  gateway:
    url: <gateway URL>
    format: anthropic-messages
    model_map:
      <agent-model-id>: "<gateway-model-id>"
  credentials:
    supplier: env
    env:
      var: GATEWAY_KEY
```